To judge whether an account is a good fit, Claude is instructed to set four things against the ICP (the customers the user's company sells to, loaded from company context): the account's size, industry, tech stack and hiring. Timing signals such as funding, trial status or a spike in activity are noted as well, and every conclusion is tied to the returned values behind it. This is the combined-reasoning pattern, Pattern 4, of the account-research skill in the Common Room plugin of Anthropic's knowledge-work-plugins repository.